**User namespaces and the Linux sandbox in Anthropic Sandbox Runtime**

Anthropic Sandbox Runtime (srt) enforces each write deny on Linux with a read-only bind mount, and a bind protects a path only in the mount namespace where it was made. A process that creates a user namespace gains full capabilities over a private copy of the mount tree and can remove the binds there. For that reason srt stops sandboxed commands from creating one. Normally a seccomp helper, which filters system calls, enforces this limit.

The helper is not always in the chain. It is absent when `allowAllUnixSockets` is set or when no helper exists for the architecture. In that case srt gives bubblewrap, the tool it uses for containment on Linux, the flag `--disable-userns`. The flag refuses a new user namespace with `ENOSPC` (`No space left on device`) and refuses nothing else. It has three conditions: bubblewrap must be 0.8.0 or later, it must not be installed setuid, and `enableWeakerNestedSandbox` must be off. Where the flag cannot be used, nothing limits namespaces, and srt logs a warning once per process.

One consequence is that `allowAllUnixSockets` and `enableWeakerNestedSandbox` together leave the limit off, since the first removes the helper and the second rules out the fallback. The result matches setting `allowNestedUserNamespaces`. The srt README therefore says that an application taking its options from several sources should trust whoever may set those two as far as whoever may set that one.

An outdated helper is a quieter gap. A helper built before the release that added the namespace limit, such as an embedder's own supplied through `seccomp.applyPath` or `seccomp.argv0`, imposes no limit, and nothing reports it. It has to be rebuilt from the current release's `vendor/seccomp-src`.